User OAuth is the documented execution path for Zoom MCP content tools in the partner-built Zoom plugin for Claude. The plugin's zoom-mcp runbook states this under the heading "Auth Reality Check" and adds a warning about the alternative: "Do not rely on Server-to-Server OAuth as a supported MCP auth model here." The warning applies to MCP use within this plugin.